Two things slow down Tunde, a sales operations analyst. He pastes Slack threads into Claude by hand because Claude cannot see them, and he retypes the same long instructions on building a pipeline review every time he asks for one.

In Claude Cowork, which is available on paid Claude plans, these problems call for two different features. Connectors link a user's apps and services so that Claude can retrieve data and take actions within them, so a Slack connector ends the pasting. Skills are instruction sets that Claude loads dynamically to improve its performance on specialized tasks, so a skill is the place for his pipeline-review method.

A connector supplies reach into a tool, and a skill supplies instructions for a task. Many connectors are not usable until each user links their own account, so Tunde may have to authenticate first.